**Fixed my OpenShell gateway config after a crash loop. Still won't start, now a container name conflict. Why?**

Anthropic's claude-quickstarts openshell-policy project hit this on NVIDIA OpenShell 0.1.2. After the gateway had failed at startup a few times, a stopped extractor container from an earlier attempt was left behind. With the config corrected, the restart still failed:

```
failed to create extractor container …: Conflict. The container name "/openshell-supervisor-extract-1-0" is already in use
```

The leftover container had to be removed by hand before the gateway could start. The project reported this to OpenShell's maintainers as an issue, saying that it expected the extractor container to be removed on failure, or else reused or replaced on the next start.